An incident has come up at one of the companies that Tomasz supports as a security analyst. He needs to understand it, see which people it affected and check which devices that company has enrolled. He also wants to know how the rest of his clients are doing before his shift ends.

The Guardz plugin for Claude, listed in the Claude marketplace, covers each of these steps. It lets users review security posture, meaning the overall state of a client's security. Users can search and investigate both incidents and issues, and they can explore enrolled devices and affected users. All of this works across the client portfolio, the full set of clients that a user serves. With his clients' Guardz data brought into Claude, Tomasz can investigate the incident, look at the users and devices, and then review posture for his other clients.